Microsoft Foundry, Claude Models on Google Cloud (Anthropic managed) and Claude Models on Google Cloud (Google managed) share the same tool runner coverage. On all three, the SDK tool runner is listed for the Messages API only, with beta status and all models included. Managed Agents is not listed for the tool runner on any of them. The tool runner is the part of Anthropic's SDKs that handles the agentic loop, error wrapping and type safety for Claude's tool calls.